**Q: Any evidence on how Claude Fable 5.2 codes at `low` effort compared with the previous generation? My boss wants something concrete before we try it.**

Two findings are worth passing along. On coding evaluations, Claude Fable 5.2 performs better at `low` effort than past models did at `low`. And in Anthropic's testing, its score at `low` came close to what Claude Fable 5.1 achieved at higher effort.

Note the limits of those claims: they concern coding evaluations, and "close to" is not "equal to". Confirm them on your own evals. If the coding work is agentic, also add system prompt text about finishing the whole task, because Claude Fable 5.2 is more likely to stop early at lower effort.